Before packing a push, git can first check with the git host which commits the host already holds. In a Claude Code self-hosted environment, a public beta on Team and Enterprise plans that runs cloud sessions on runners you deploy, you get that behavior by launching the runner with the `--configure-git` flag on Claude Code v2.1.257 or later. The runner enables it by putting `push.negotiate = true` in global git config.